Running Claude Haiku 5.5 without thinking restricts how a Claude API request can use effort. The level has to stay at `high` or lower, and it can't be changed per message. Breaking either rule yields a 400. Both restrictions come with `thinking: {type: "disabled"}`, which the model refuses alongside the `xhigh` and `max` levels.

This pairing fails on Claude Haiku 5.5:

```json
{
  "thinking": {"type": "disabled"},
  "output_config": {"effort": "xhigh"}
}
```